Closed calls need a check of their own in any application that executes custom tools for Claude Managed Agents (beta). A custom tool call can close before the application has run it, and an interrupt to the session is one way this happens. The application should skip such a call. This rule sits alongside the `evaluated_permission` check, which says whether a call is `allow`, `ask` or `deny`: even a permitted call is left alone if it closed first.